The Google Drive, Gmail, Google Calendar and Slack connectors, which link those tools to Claude in Claude.ai, need two steps before Claude can build a project status report from them. The user connects each tool, then makes sure that it is toggled on in the chat bar settings. Claude can then access email threads, Drive file updates, calendar events and Slack conversations to piece together what is actually happening with the project.